Choosing a region for agents on Amazon Bedrock means choosing among 14, fewer than the 27 that serve Claude's Messages API. In Asia Pacific the options are Tokyo (`ap-northeast-1`), Seoul (`ap-northeast-2`), Mumbai (`ap-south-1`), Singapore (`ap-southeast-1`), and Sydney (`ap-southeast-2`). Europe has Frankfurt (`eu-central-1`), Stockholm (`eu-north-1`), Ireland (`eu-west-1`), and London (`eu-west-2`). The Americas have `ca-central-1`, `sa-east-1`, `us-east-1`, `us-east-2`, and `us-west-2`. Those are the regions offering Claude Managed Agents.